**I assumed that leaving out `availableDisplayModes` and passing an empty array were the same thing for an MCP App. Are they?**

They aren't. `availableDisplayModes` is the list of display modes that a view (one rendered instance of your MCP App's UI in Claude) passes in the second argument of the MCP Apps SDK `App` constructor.

With no list at all, Claude treats the view as supporting both `inline` (in the conversation) and `fullscreen` (side panel or full screen).

With an empty list, or a list that lacks `fullscreen`, Claude shows no expand button above the view and doesn't automatically move the view out of the conversation. If your expand button has disappeared, check whether you passed an empty list or one that contains only `inline`.